**I finished the Claude Cookbook custom skills notebook and want my test skills gone, but my workspace has other skills I care about. Can I clean up safely?**

Yes, custom skills can be removed selectively. The notebook defines a Python helper, `review_and_cleanup_skills`, whose `dry_run` argument defaults to `True`. In that mode it deletes nothing and only shows what would be removed.

```python
review_and_cleanup_skills(client)                 # preview only
review_and_cleanup_skills(client, dry_run=False)  # deletes
```

With `dry_run=False`, the helper permanently deletes the skills created in the notebook, so run the preview first. It picks them by display name: "Financial Ratio Analyzer", "Corporate Brand Guidelines" and "Financial Modeling Suite". Skills with other names are listed in the report and left in place.